**Global describe and full describe in the Salesforce REST API**

`GET /sobjects` is Salesforce's global describe, a lightweight call with per-object flags. `GET /sobjects/{type}/describe` is the full schema for one object. The API reference in the `salesforce-api` skill of Anthropic's claude-tag-plugins repository calls the second one heavy and advises caching it.

```
GET /sobjects
  flags: queryable, createable, updateable, deletable, custom, searchable

GET /sobjects/{type}/describe
  fields[]: type, length, createable, updateable, nillable,
            picklistValues, referenceTo, relationshipName
  childRelationships[]
  recordTypeInfos[]
```